Every time a veterinary clinic's scheduling agent is redeployed, open conversations on Claude Opus 5.5 stop matching their earlier reasoning, although the request-building function did not change. The agent reloads each chat from its database after a restart and renders it again.

Preserved thinking requires that the `system` prompt, `tools` array and earlier `messages` sent back to the Claude API match those that produced each `thinking` block. The request builder is only one place where they can change. The audit should cover all of these paths:

- the request builder
- compaction or truncation
- reminder or context injection
- media handling
- persistence and resume, meaning anything that re-reads the conversation from a store and re-renders it
- process restart and deploy
- plugin or MCP connection
- sub-agent transcripts
- model switching

For the clinic, persistence and resume plus restart and deploy are the paths to inspect first.